Inside the service class of a reading-club app, a developer declared a small `BookList` class to hold titles that Claude suggests. The JSON comes back, but it can't be turned into a `BookList` object. The nested class was declared without `static`.

For structured outputs (Claude responses in JSON that follow a schema), the Claude Java SDK deserializes responses into your class instances using the Jackson Databind library, `com.fasterxml.jackson.databind`. Jackson can't instantiate non-static inner classes. Schema classes therefore have to be either top-level classes or `static` nested classes.

Adding one keyword fixes the nested version:

```java
static class BookList {
    public List<String> books;
}
```

Moving `BookList` out to a top-level class works as well. Either form gives Jackson a class that it can create when converting Claude's JSON.